**Our UI generator has always relied on `temperature` for design variety. What's the approach on Claude Opus 4.8?**

Have the model propose options before it builds. This is the approach to use with Claude Opus 4.8 if `temperature` was previously your source of design variety. For example:

```text
Before building, propose 4 distinct visual directions tailored to this brief (each as: bg hex / accent hex / typeface — one-line rationale). Ask the user to pick one, then implement only that direction.
```

The proposal step breaks Claude Opus 4.8's default house style of cream backgrounds and serif display type. It also puts the choice in your users' hands, and the directions it produces differ meaningfully from one run to the next.